**Rendering footnotes with one code path**

A footnote showing a quotation and the name of its document can be built the same way for plain text, PDF and custom content sources, because Claude API citations have a common core. The quoted passage, the document's position counted from 0, its title and the citation kind are always there; only the start and end pair varies by kind.

```json
{
  "type": "page_location",
  "cited_text": "Water is essential for life.",
  "document_index": 1,
  "document_title": "PDF Document",
  "start_page_number": 5,
  "end_page_number": 6
}
```

The common fields are `type`, `cited_text`, `document_index` and `document_title`.